At a bike-share company, a maintenance service hands every reply straight to the next step: JSON goes to the database, and any tool call gets executed. The team is moving it to Claude Sonnet 5.6, where it uses structured outputs (schema-shaped JSON) and strict tool use (tools marked `strict: true`), and wants to keep incomplete or mismatched data out.

The fix is to read the stop reason, the value that says why the model stopped, before touching the content. Three values decide what happens on Claude Sonnet 5.6:

- `end_turn`: the only value at which the JSON output should be used.
- `tool_use`: the only value at which tool calls should run.
- `schema_enforcement_failed`: the response didn't match the schema, so the service discards it and tries again, with a cap on the number of retries.

On Amazon Bedrock, that last case arrives as an error instead of a stop reason.